**The idle checkpoint in Claude Managed Agents**

The checkpoint is what Claude Managed Agents (beta) takes of a session's sandbox when that session goes idle. It preserves the full sandbox state: the filesystem, installed packages, and any files the agent created. The preservation has a limit of 30 days, measured from the creation of the sandbox. Beyond that point the state is unrecoverable, and resuming the session starts it in a fresh sandbox.